Before launch, a museum's developer sketches a flowchart for an agent that reorganizes exhibit caption files. The curators want fewer approval prompts, and she needs to know which branches to draw if the platform judges each action.

In Claude Managed Agents, that is the permission policy `{"type": "auto"}`. Every tool call under it ends in exactly one of three ways:

- **Runs:** the server determined that the call is safe.
- **Denied:** the server evaluated the call as high-risk, so the tool does not run.
- **Pauses:** the server reached no determination, so the session waits for the client's `user.tool_confirmation` event.

The flowchart should show no curator on the first branch. `auto` is not a human checkpoint: a safe call runs before any person sees it, and its effects may not be reversible. A tool whose calls a curator must review first needs `always_ask`.